`tools.agent_toolset_20260401.configs.web_fetch.permission_policy` is a read-only block in the `anthropic_beta_bedrock_agent` data source of the Anthropic Terraform provider, which is in public beta. The data source represents a Managed Agents agent on Amazon Bedrock, and this block holds the permission policy for executing the web_fetch tool. It has three nested attributes: `always_allow`, `always_ask` and `auto`. The schema reference documents no fields inside any of the three.